**Q: Are some kinds of connectors simply not accepted in Anthropic's directory? Mine draws charts, and a colleague told me anything visual is banned.**

Your colleague overstated it. Design tools that produce diagrams, charts, or UI mockups are allowed, so drawing charts isn't an unsupported use case.

Anthropic's connector directory doesn't accept MCP connectors that do either of these:

- Transfer money, cryptocurrency, or other financial assets
- Generate images, video, or audio through AI models

The media restriction is about generation through AI models, which rules out something like a connector that makes videos with an AI model. Your chart connector still has to meet the directory's other review criteria, such as those for tool design and functional quality.